Marek is prototyping a support bot that should remember common issues. His script makes one request, receives Claude's request to read its notes, and stops there without an answer. He has started writing his own loop around the call.

The Claude Cookbook's Python notebook on memory and context management with Claude Sonnet 4.6 includes a helper for this. The memory tool (`memory_20250818`) gives Claude files under `/memories`, and it is implemented client-side, so Marek's code has to carry out the operations Claude asks for. The helper `run_conversation_loop()` from `demo_helpers.py` handles the whole cycle. It calls Claude's API with the memory tool enabled, executes the memory tool uses, continues until Claude stops using tools, and returns the final response.

```python
from memory_demo.demo_helpers import run_conversation_loop
```

Marek passes in his client, model, messages and memory handler, and he gets the finished reply back from that one function.